Anthropic's Claude adoption roadmap for financial firms places enterprise controls in its foundation phase, the stage before a pilot launches. Four controls need to be configured then: SSO (single sign-on), SCIM, audit logs and custom data retention. The roadmap also says to scope governance in parallel. Model risk management, SEC/FINRA alignment and data-privacy (GDPR/CCPA) review should run alongside access setup. The roadmap is part of the guide "Claude for the financial industry."